Kodif is a customer support automation platform founded by a former Uber engineering leader. Its AI agents run on Claude, Anthropic's model, accessed through Amazon Bedrock on AWS. According to Anthropic's customer case study, these agents automate up to 90% of support tickets. Kodif aims to change what a support department is for, turning a function traditionally run as a cost center into a source of revenue and business intelligence.